**Q: What do I feed `/org-voice-guide`? Will a few donor letters do?**

Give this Claude for Nonprofits skill in Claude Cowork your organization's voice or style guide, if one exists, plus three to five examples of your materials. Newsletters, website pages, grant applications and donor letters all work. You can attach them to your message, or Claude can find them in your connected tools.

Donor letters alone may leave gaps if you write to other readers. Check that the examples cover each audience you address, such as donors, funders and the people you serve, because that is how Claude learns your organization's voice for each one.